**Five mistaken beliefs about where Claude features work**

*"Claude Platform on AWS is another name for Amazon Bedrock."* They are two platforms. Claude Platform on AWS is run by Anthropic and has same-day parity with the first-party Claude API. Amazon Bedrock belongs with Google Cloud Vertex AI and Microsoft Foundry among the third-party platforms.

*"There is one Claude offering on Google Cloud."* There are two. The docs' name for Claude on Vertex AI is "Claude Models on Google Cloud (Google managed)". "Claude Models on Google Cloud (Anthropic managed)" is distinct, and Vertex AI's feature support cannot be carried over to it.

*"Bedrock has compaction in beta, so every form of it is safe to use with Claude Fable 5.2."* For Claude Fable 5.2 and Claude Mythos 5.2 on Bedrock, Anthropic's docs leave both models off the lists for on-demand, background and keep-tail compaction. The tool runner compaction helper is in the same position. A design should not assume any of them.

*"Tool use works on Bedrock, so tools can be changed mid-conversation."* Tool use is GA on Bedrock, but mid-conversation tool changes are a separate capability. Neither Claude Fable 5.2 nor Claude Mythos 5.2 is documented for it on Bedrock. Fallback credit is likewise undocumented for both models there.

*"An SDK class works wherever the model is served."* The SDK classes that link browser use or computer use to a browser or desktop of your own are a counterexample. The docs show neither Claude Fable 5.2 nor Claude Mythos 5.2 on Bedrock for these classes, so a Bedrock project using either model should not be built around them.